**I run a Debian derivative on an ARM laptop. Will the Claude desktop app work for me?**

ARM is fine as long as it is arm64: the Claude desktop app for Linux (currently in beta) supports two architectures, x86_64 and arm64. For the operating system, it needs a Debian-based distribution, specifically Ubuntu 22.04 or later, or Debian 12 or later. Your derivative sits in a gray area. Other Debian-based distributions that meet these requirements may run the app, but they aren't officially tested. If you want a tested setup, use Ubuntu 22.04 or newer, or Debian 12 or newer.